A help desk lead at a furniture retailer runs every customer request as a ticket. After an agent walks a shopper through checkout by viewing the shopper's browser live, he wants a note on the ticket that the walkthrough happened, without it appearing as a public reply.

For Zendesk, the customer support co-browsing guide in the partner-built Zoom plugin (anthropics/knowledge-work-plugins on GitHub) calls `zendesk.tickets.addComment` once a Zoom Cobrowse session is over. Zoom Cobrowse is the SDK that lets agents view and assist a customer's browser in real time.

```javascript
await zendesk.tickets.addComment(ticketId, {
  body: `Cobrowse session completed. PIN: ${pin}. Duration: ${duration}`,
  public: false
});
```

The comment body states that the session completed and records its PIN, the code the customer shared with the agent, and its duration. Setting `public: false` marks the comment as not public.